The Claude API would merge a message into the one before it when both have the same role, or when the later one has `role: "system"`. Such a merge must not happen across the line between summarized and retained history. For on-demand compaction, the beta `compact-2026-09-04` that replaces earlier messages with a signed summary, this gives a check to run on the first message kept: its role differs from the last summarized message's role, and it is not a system message.